Eligible Claude Enterprise organizations gained, in beta, a way to manage tags on their claude.ai projects programmatically as of a claude.com changelog entry dated Dec 10, 2026. Anthropic titled that entry "Admin API for project tags is now available" and marked it Beta, listing Claude as the product, Enterprise as the account type, and IT and admins as the department. The feature it describes is the Admin API for project tags.